A developer at an insurance brokerage wants a quoting plugin to reach only the sales team in the company's Claude Enterprise organization. He knows the team by its name in a spreadsheet and has nothing that the API would recognize as the group's identifier.

Access to an organization-owned plugin is handled by installation settings in the Plugins API, which can be set for the whole organization or for one group:

```
POST /v1/organizations/plugins/{plugin_id}/installation_settings/{target}
```

Groups in installation settings are identified by IDs that start with `rbac_group_`. Those IDs are supplied by the group endpoints of User management, and none of the Plugins API's five resources covers groups. His script therefore has two steps. It first obtains the sales group's `rbac_group_` ID from the User management group endpoints, then uses that ID when setting the installation setting. The write needs an Enterprise Admin API key, and it accepts the `write:plugins` scope.